Dr. Brandt is a developmental biologist who spends most days at the bench. His lab now produces scRNA data along with spatial and epigenetic measurements of individual cells. He has heard that neural-network methods would suit this work, but he has no spare weeks to read long manuals.

He is the kind of user the scVI-Tools skill bundle for Claude is designed for: scientists analyzing single-cell data, including spatial, epigenetic and scRNA data, who want to use deep learning methods from scvi-tools without reading through extensive documentation. The bundle is one skill that provides step-by-step workflows, parameter tuning guidance and troubleshooting for the models it covers. To begin, Dr. Brandt downloads the scvi-tools skill ZIP file, opens skills in Claude.ai, selects Add, chooses the upload option and selects the ZIP.